**`image_index` in the Claude Cookbook zoom tool**

`image_index` is the one optional property in the `input_schema` of the `zoom` tool from the Claude Cookbook's Python recipe, a tool that crops and magnifies part of an image for Claude. It is an integer selecting which image to zoom into, with the images in the conversation counted from 0. When the conversation has only one image, the property is left out. It does not appear in the schema's `required` list, which holds only `x1`, `y1`, `x2` and `y2`.

```python
"image_index": {
    "type": "integer",
    "description": "Which image to zoom into, counting images in the conversation from 0. Omit when there is only one image.",
},
```